An IT lead at a logistics firm is moving staff from Claude Enterprise to Claude Desktop on 3P, the setup where the desktop app routes inference through a third-party provider such as Amazon Bedrock. She wants people to bring over history from the company's organization and nowhere else.

The setting for this is `allowedOrganizationUuids`, set to the organization's ID. Once the list is in place, users import by sign-in only, and only from listed organizations. Personal accounts are refused, and both import from a file and import from earlier sessions on the computer are turned off.

Two cautions apply. The list needs Claude Desktop 2.26454.0 or later, and earlier releases ignore it. She should also decide first whether employees who used personal accounts for work should bring that history in, because the list will refuse those accounts. The alternative is open import.